# Code review: a first draft of Sign in with Claude in Python

The draft below, with imports and constants omitted, starts the Sign in with Claude flow (a Beta Service) against `auth.claude.com`.

```python
ASSERTION = Path(os.environ["CLIENT_ASSERTION_FILE"]).read_text().strip()
STATE = secrets.token_urlsafe(32)
VERIFIER = secrets.token_urlsafe(64)

query = urlencode(
    {
        "response_type": "code",
        "client_id": CLIENT_ID,
        "redirect_uri": REDIRECT_URI,
        "scope": "openid email",
        "state": STATE,
        "code_challenge": VERIFIER,
    }
)
```

**1. The assertion is read once.** The client assertion is the JWT that authenticates the app, and its file rotates. Move the read into a function and call it every time:

```python
def client_assertion() -> str:
    return Path(os.environ["CLIENT_ASSERTION_FILE"]).read_text().strip()
```

**2. The random values are module constants.** Each sign-in needs three new ones, stored with the user's browser session: `state` for the callback check, `nonce` for ID token validation, and the PKCE (Proof Key for Code Exchange) code verifier for the code exchange.

**3. `nonce` is missing.** Generate it with `secrets.token_urlsafe(32)`, as with `state`, and add it to the query.

**4. The verifier is in the URL.** It has to stay out. `code_challenge` carries the verifier's S256 hash, from `create_s256_code_challenge(code_verifier)` in `authlib.oauth2.rfc7636`. Add `code_challenge_method=S256` as well, since PKCE with `S256` is required. The finished query holds `response_type=code`, `client_id`, `redirect_uri`, `scope`, `state`, `nonce`, `code_challenge` and `code_challenge_method`.

**5. Check the cookie once the values move to the session.** The browser has to send it on the redirect from `auth.claude.com`, which requires `SameSite=Lax`. If the app's main session cookie is `Strict`, leave it that way and add a separate `Lax` cookie for the sign-in values.